**Choosing scopes for a Claude Compliance API integration**

A scope is a permission that an API key carries. For the Compliance API, the scope you need follows from the data your integration touches. A Compliance Access Key (prefix `sk-ant-api01-`) is created in claude.ai and carries the scopes selected at creation.

| Your integration needs to | Key | Scope |
| --- | --- | --- |
| Read organization-wide activity events from the Activity Feed | Any key that holds the scope | `read:compliance_activities` |
| Retrieve claude.ai chats, files, and projects | Compliance Access Key | `read:compliance_user_data` |
| Delete claude.ai chats, files, and projects | Compliance Access Key | `delete:compliance_user_data` |
| List users' sessions in Claude apps and agents, such as Cowork and Claude Code, and retrieve the transcripts | Compliance Access Key | `read:compliance_user_data` |

**If you only need events,** choose `read:compliance_activities`. The Activity Feed accepts any key that has it.

**If you need content,** one scope covers two jobs. With `read:compliance_user_data`, a Compliance Access Key fetches chats, files, and projects, and it also lists sessions and fetches their transcripts.

**If you need to remove content,** look to `delete:compliance_user_data`, which is a separate scope from the one for retrieval.

**If you read plugins, connectors, or connector requests through the Admin API** with `read:compliance_org_data`, keep in mind that this use of the scope depends on the Compliance API being on. While it is off, keys can't read those resources with that scope. They can again as soon as it has been turned back on.